`url_sources` is a block in the `anthropic_beta_agent` resource of the Anthropic Terraform provider, at the path `tools.agent_toolset_20260401.configs.web_fetch.url_sources`. The resource defines a Claude Managed Agents agent, and the block sets which sources contribute URLs that the agent's web_fetch tool may fetch. Its three optional attributes are `client_tool_results` (results of custom tools), `server_tool_results` (results of web_search and web_fetch) and `user_input` (the text of user messages). Each of the three defaults to "all". This example, placed in the `web_fetch` config, changes only the first:

```terraform
url_sources = {
  client_tool_results = { none = {} }
}
```